A backend engineer is untangling a deadlock with Claude Opus 4.7 in Claude Code, the agentic coding tool that runs in the terminal. She wants more than the `high` setting gives her, but she does not want to jump all the way to the top of the scale.

Claude Code 2.1.111 added a step for this case. Effort levels tune speed against intelligence, and that release introduced `xhigh` for Opus 4.7, placed between `high` and `max`. She can select it in three places: the `/effort` command, the `--effort` flag, or the model picker.

The level was tied to one model. In 2.1.111, `xhigh` applied to Opus 4.7, and other models fall back to `high`, so choosing it with a different model gives her `high` effort.